**The button shows, but can the request be sent?**

Seeing **Request higher limits** on the **Rate limits** page of the Claude Console is one permission, and submitting the request is another. On Claude Platform on AWS, an Admin whose policy makes the button visible holds `ListAccountRateLimitIncreaseRequests`, yet sending still calls for `CreateAccountRateLimitIncreaseRequest`. Each has account scope and needs `Resource: "*"`. Without the Admin role the button is unavailable regardless of those grants, although simply reading the current limits is not subject to IAM action checks.